Amara, a student building a contract-reading side project on the Claude API, has been cutting long agreements into pieces in a text editor before summarizing each piece. She wants the cutting done in code.

The Claude Cookbook's summarization guide does this with a small Python helper, which is the first step of meta-summarization (summarizing pieces separately and then combining the results):

```python
def chunk_text(text, chunk_size=2000):
    return [text[i : i + chunk_size] for i in range(0, len(text), chunk_size)]

def summarize_long_document(text, max_tokens=8192):
    chunks = chunk_text(text)
```

By default, `chunk_text` returns fixed slices of 2,000 characters, measured in characters of the string and not in tokens. Passing a different `chunk_size` changes the slice length. The `summarize_long_document` function begins by calling it, and the rest of that function summarizes each chunk with `claude-haiku-5-5` and merges the results with `claude-sonnet-5-5`.